Extra repeat runs and extra cases come first, by cost, when an eval cannot detect the improvement sought in a Claude API prompt. Two options remain beyond them. The metric can change from binary pass/fail to a pairwise comparison or a continuous score. Alternatively, iteration can run on just the cases that discriminate between variants, as long as the whole set is run at the end to confirm the result. All four are levers for improving an eval's resolution.